**Q: I'm in bypass permissions mode, so Claude shouldn't be asking me anything. Why did it ask before uploading a file to our MCP server?**

This question is asked regardless of mode. In Claude Desktop on 3P, version 19.56994.0 or later, Claude asks once before it sends the first file to a managed MCP server (one your administrator deployed), and once before it saves the first file that server offers for download. Both questions appear even in **Auto mode** and bypass permissions mode.

After you approve, the tool's policy and your permission mode decide whether Claude asks before a call. Files that arrive inside a tool's result, such as a Gmail attachment, get no separate question.